**Q: My colleague and I would each have an assistant on Inkbox. I assume one of us has to copy messages from one assistant over to the other if we want them to coordinate?**

No one needs to relay the messages. The Inkbox listing in the Claude marketplace says that two assistants on Inkbox can message each other directly via the Agent2Agent protocol, "with no person passing notes between them." If your assistant and your colleague's assistant are both on Inkbox, they have a direct route to each other. One limit in the listing still applies: the assistant acts only when you ask it to, and Inkbox does not wake the model or send anything on its own.